**Q: We launch a service next week with zero alerts. Surely the oncall-kit has a routine where Claude keeps an eye on it until we build some?**

It has none. Anthropic's oncall-kit has no standing routine for new services, because detection is always deterministic. Before or at launch, you make a one-off request in the channel instead:

```
@Claude {{service}} launches soon and has no alerts. Propose conservative
starter rules — borrow thresholds from our closest existing service's
mined values plus standard defaults — paste-ready for {{alerting tool}},
for a human to install before launch.
```

A human installs the proposed rules. From the first real incident onward, the post-incident loop tunes them. That loop consists of triage's question "would a rule have caught this earlier?" plus the alert-coverage report.